**One investigation, three audiences: where root-cause-capa puts its content**

An investigation by the `root-cause-capa` skill, part of Anthropic's Claude for Manufacturing plugin, feeds internal documents, a customer pack and a Quality Register row. Each is allowed different content.

**Internal documents** are the fullest. They include ranked candidate causes, each a chain with For and Against per link and distinct Confirm and Kill tests, followed by one cheapest discriminating test. The 8D corrective action report sits in the controlled template of the plant or customer, captured during `onboarding`, and is never house-styled. The evidence appendix holds the aligned timeline with verified skew and residual uncertainty, the computed SPC (statistical process control) view, the lot analysis, clean checks, checks that could not run and all cited source files. Its figures block ties every limit, mean, ratio, count and cluster share to a computation, and backs any absence claim, such as no maintenance event in the window, with the query that came back empty.

**The customer pack** must exclude the internal 8D's cost data, other customers' names, supplier identity and internal process detail. The figures block also stays internal. Removals appear as a reviewable diff that the quality owner approves, never as a silent filter. A recurrence is kept, because taking it out would misrepresent the case rather than redact it.

**The Quality Register row** carries the least. It names the nonconformance record and the 8D by identifier with a one-line summary, and takes nothing from the internal cost data or the redacted pack. It shows the supplier-caused flag only, while the supplier signal itself stays on the Supply Chain page.